The clinical trial protocol template in the clinical-trial-protocol skill of Anthropic's anthropics/healthcare repository calls version control important for tracking protocol development, revisions and amendments, and necessary to ensure that all staff conducting the study use the correct version. With each revision, the version number and date in the footer of each page should be updated. When an approved and "final" protocol is changed, the protocol amendment history should be maintained, as covered in Section 10.4.